**Same scope, different results from laptop and CI**

*Both of my tokens carry `org:admin`. Shouldn't my CI job be able to do everything I can do from my laptop on the Workload Identity Federation endpoints?*

No, because the two tokens represent different kinds of identity. The Claude Admin API's Workload Identity Federation (WIF) endpoints accept an `org:admin` token from either of two routes. When you sign in interactively, for example with the `ant` CLI, the token acts as you, a user. When a workload gets its token through federation, the token acts as a service account. The permissions differ: a federated token cannot perform every operation on the WIF endpoints. Plan your pipeline knowing that matching scopes don't mean matching permissions.